A developer is building an app that identifies houseplants from photos, and she has started writing a converter to reshape each picture into whatever the Claude API expects. With Claude for Foundation Models, the beta Swift package that offers Claude through Apple's Foundation Models framework on the OS 27 betas, that converter is unnecessary. She passes image content through the framework's standard session API on `LanguageModelSession`, and the package translates it into the Claude API's image format.

One condition applies to the model. Every `ClaudeModel` declares its capabilities, the list of what it accepts, and image input is among the possible entries. Models whose capabilities include image input declare the framework's vision capability, so she picks such a model for the photo feature. The requirements for the images themselves are those of Claude's Vision feature.